When repeated old-versus-new comparisons keep surfacing fresh differences, the README for the code-modernization plugin says the loop is ended by a person's decision about which inputs count as in scope. For that reason the verify command in this Claude Code plugin now takes the scope from the intent stated to the front-door `modernize` command. The README draws this point from its trial rewriting a COBOL job in Java on the AWS CardDemo codebase.